A student uses Claude Code on an old Windows laptop where Git Bash takes more than 10 seconds to start, so every shell command dragged. After an update the commands felt quicker, but an `ssh` command that uses her passphrase-protected key stopped working.

Both effects come from one release. Claude Code 2.1.348 (December 15, 2026) improved Bash command speed on some slow Windows PCs where Git Bash takes over 10 seconds to start. On those PCs, `ssh` now needs an SSH agent for keys with a passphrase.

An SSH agent is a program that holds an unlocked key for other commands to use. She should run one and load her key into it before asking Claude to use `ssh`. The requirement concerns keys with a passphrase on the affected slow PCs.